**Token Passthrough and the Confused Deputy Problem in MCP**

Token Passthrough and the Confused Deputy Problem are two Model Context Protocol (MCP) security topics tied to particular server designs. Token Passthrough matters most when an MCP server calls other APIs: the server must get a separate token for each of those APIs. The Confused Deputy Problem matters most when an MCP server proxies OAuth with one static client ID: the server must get the user's consent for each MCP client.